`type` is an optional field in the response of Delete file, the Claude API's Compliance API endpoint `DELETE /v1/compliance/apps/chats/files/{claude_file_id}`, which permanently deletes a file. The field is a constant string that confirms the deletion. Its value is `"claude_file_deleted"`, which is also its default. In the JSON body it appears like this:

```json
"type": "claude_file_deleted"
```